**Does a paused run still count as in progress?**

Yes. When a workflow run (an execution of an agent-written multi-agent program) pauses in a Claude Managed Agents beta session, say at the session's budget, it has not ended, so a client should keep it on its list of live runs. Only `workflow_run.status_ended` removes it from that list, just as `workflow_run.created` added it. The term for this whole span, covering both running and idle time, is "open."